Approved user profiles come first when a platform turns on Enterprise Frontier Safeguards (EFS) in an existing Claude Platform workspace that carries traffic. Get the user profiles of that workspace's customers approved and send their IDs with requests. Any other traffic should be moved out of the workspace. The order matters because Anthropic can refuse requests without an approved ID once EFS is on.